"Summarize this meeting" is all Dana, an office administrator, ever types. Sometimes the reply is the length she wanted and sometimes it isn't, so she reshapes it by hand before sending it to the team.

The skill she needs is Product Description, from the AI Fluency Framework taught on Claude Academy. Product Description means specifying the outputs you need from Claude for each task, including format, style, length and level of detail. Dana's short request leaves all four unstated. A fuller one reads: "Summarize these notes as five bullets in a neutral tone, under 120 words, covering only decisions and who owns them." That sentence gives a format (bullets), a style (neutral), a length (under 120 words) and a level of detail (decisions and owners). She should answer the same questions again for each task.